In the S&P Global plugin, the `earnings-preview-single` skill saves raw research data to intermediate files in `/tmp/earnings-preview/`. Before the HTML report is generated in Phase 7, Claude is required to read all of those files back into context using `cat` commands. The skill treats the files, and not memory of the earlier conversation, as the single source of truth for each number, quote and source URL that the report contains.